**Running several tools in parallel with Claude**

A developer who wants two tools to run side by side, such as two `set_reminder` calls for Jan 1 ("Taxes due" and "Doctors appointment"), needs Claude to request both at once. Claude's tool calling permits this, because a single assistant message may carry multiple tool use blocks, each one a request to run a tool. Developers should not count on it happening every time. As the Claude Academy course "Claude with Google Cloud's Vertex AI" explains, without naming a model version, this behavior can be hard to obtain consistently.